**Fetching compliance review items and notices from TypeScript**

A single compliance review item is read by ID at GET /v1/compliance/review/items/{item_id} and typed as `BetaComplianceReviewItem`. Compliance review notices are read as a collection at GET /v1/compliance/review/notices and typed as `BetaComplianceReviewNoticesPageCursor`. The Anthropic TypeScript SDK places both beta calls under `client.beta.compliance.review`: `items.retrieve` for the item and `notices.list` for the notices.

```ts
// GET /v1/compliance/review/items/{item_id}
client.beta.compliance.review.items.retrieve(itemID, { ...params })
// GET /v1/compliance/review/notices
client.beta.compliance.review.notices.list({ ...params })
```